The Artifact tool in Claude Code was changed in version 2.1.281 to let Claude load scripts from unpkg.com in artifact pages. The same release reworked the session artifact links that sat under the prompt, merging them into a single footer pill. That pill reads `⧉ name` or `⧉ N` and opens `/artifacts`, a list that now puts the current session's artifacts first.